The design notes for a golf course's tee-time agent include a box labeled "on 401, fetch fresh token and retry." The developer is estimating how long that box will take to build.

If the agent acts for no single user and the booking MCP server supports them, workload authorization grants remove the box. They are part of Claude Managed Agents, in beta and available by request. You add a `wag` credential to a vault and register your issuer URL with the server's authorization server once. Anthropic then obtains access tokens by signing a grant, a short-lived JWT, and exchanging it.

Anthropic requests a token in these cases:

- A call needs one for the first time.
- The current token nears expiry.
- The server returns a 401.

You have no token or secret to create, store or rotate.